**How many events does that Zoom plugin guide list for the web Video SDK, and how are they grouped?**

The event-handling guide for the Zoom Video SDK for Web closes with a reference table of 19 client events. The guide ships in the partner-built Zoom plugin in Anthropic's knowledge-work-plugins GitHub repository. Each row gives an event name, its category and when it is triggered.

There are ten categories: Session, Participant, Video, Audio, Share, Chat, Recording, Transcription, Device and Network. Audio is the largest with four events. Participant, Video and Share have three each, and the other six categories hold one event apiece, such as `connection-change` under Session and `caption-message` under Transcription.